Which columns should the table have? A developer at a dental supply wholesaler is copying Claude's Slack tool sets into an internal database each week and needs the exact fields.

The tool sets are Claude Tag Bundles, named sets of access with optional instructions. Listing them with the Claude Tag API (beta, Claude Enterprise organizations only) returns a paginated list, newest first, with a `data` array and a `next_page` field:

```json
{
  "data": [
    {
      "type": "bundle",
      "id": "capp_011CZkZjLP1cWxj5EtMmdgbq",
      "display_name": "Support tools",
      "description": "Issue tracker and the support runbooks repository.",
      "instructions": "Check the support runbooks before you answer a customer question.",
      "created_at": "2026-09-12T08:15:30Z",
      "updated_at": "2026-09-30T13:02:47Z"
    }
  ],
  "next_page": null
}
```

Each Bundle object has `type` (`"bundle"`), `id`, `display_name`, `description`, `instructions`, `created_at` and `updated_at`, so the table can mirror those seven fields. In Python, the list comes from `client.beta.organization.claude_tag.bundles.list()`.